Wonda, Wondr Health's Claude-powered AI coach, drew disclosures during testing that human coaches would not have heard: evaluators told it things they wouldn't tell a human coach. This echoed what Wondr's Zendesk data first revealed, when participants asked the existing Zendesk bot questions anonymously that they wouldn't ask a human. Anthropic's case study argues that an AI coach trusted enough to surface those questions, and that answers them accurately and safely, points to support participants weren't getting before and to a new input into Wondr's care model.